**Authorizing a file URL that your MCP server gives Claude**

Whoever has a signed file URL can use it up to its expiry, so scope every URL that your connector hands to Claude narrowly: one file, and one direction, either upload or download. Put the authorization in the URL itself, for example as a short-lived signature. When you sign with temporary credentials like a cloud role's, pick ones that don't expire before the URL. In the experimental MCP extension `io.modelcontextprotocol/files`, the object that carries such a URL is called a target, and you mark this arrangement by setting the target's `credentials` field to `"omit"`.